**How should I divide cases into train and held-out test before auto-tuning a Claude API prompt? I want the tuning to target failures.**

Draw the split at random, stratified by `tags[0]` (each case's first tag), so that train and test come from the same population. Never choose cases by baseline score. You still get the targeting you want: the analyzer, the step of the hillclimb that studies train results and proposes fixes, can concentrate on the failures inside the randomly drawn train slice. Focus is applied after the split and plays no part in drawing it. As a check, confirm at baseline that the train and test means agree within noise.